The "Recommended Answer Pattern" in the Zoom plugin's Component View breakout rooms reference is a two-step procedure for breakout room questions about the Zoom Meeting SDK for web. The plugin is partner-built and lives in Anthropic's knowledge-work-plugins repository.

1. If the user is on Component View (`ZoomMtgEmbedded`), confirm whether they are trying to automate breakout rooms or just use the built-in UI.
2. If they need automation, identify the exact SDK version and view, then confirm whether the needed API exists for that view, without assuming parity between views.